**Is the Sight Reading plugin for Claude only for generating exercises? I assumed that's all it does.**

No, it does more than exercises. The Sight Reading plugin includes two skills, each with its own job. The first, `piano-exercises`, writes new piano sight-reading exercises at a level you choose and turns them into a printable PDF and a page that plays them aloud. The second, `piano-lesson-plan`, plans a piano lesson and the week's practice for a student, and it works for any piece. A teacher could use one skill to get fresh reading material and the other to structure a lesson around whatever repertoire the student is learning.